**A continue request can't send `tools`**

A continue request is any request on a Claude Messages API message thread after the create request that started it, and it isn't allowed to include `tools`. For async tools, the consequence is that the wait tool must be declared on the create request. If it was omitted, the fix is to replay the conversation in a new create request that declares it. Doing so changes `tools`, so some models require you to leave out `thinking` blocks in the replay.